**Q: So the cookbook's sample hiring analysis claims the new engineers pay for themselves, but how does it come up with that? I'm curious what it bases the return on.**

The ROI section of `hiring_decision.md`, a fictional sample report in the chief of staff agent folder of anthropics/claude-cookbooks, starts with capacity. Going from 25 to 28 engineers adds 12%, and a 1.5x senior-versus-junior productivity multiplier raises that to about 18%. Three revenue scenarios follow: accelerated product development (A), technical debt reduction (B), and quality improvements that cut churn from 2.5% to 2.0% (C). Payback is the $909,000 first-year investment divided by annual impact. The conservative case (A only, $144K) takes 6.3 years, the moderate case (A + C, $288K) takes 3.2 years, and the optimistic case (all, $444K) takes 2.0 years.